**Migrating Linux computers to Claude Enterprise**

Linux users of Claude Desktop, which is in beta on that platform, move from a cloud provider to Claude Enterprise through the same procedure as other users, with two platform details. Claude relies on an unlocked desktop keyring on every computer, KDE Wallet or GNOME Keyring for instance, to protect what it saves. The configuration keys are written as JSON in a file owned by root, and wrong ownership or permissions make Claude disregard all of them. That file is `/etc/claude-desktop/managed-settings.json`.